**Hints for how a permission prompt should be presented**

A host that shows permission prompts for the TypeScript Claude Agent SDK can be told two things about a prompt through the options that `canUseTool` receives. When a lasting "always allow" choice should be left out, the hint is `suppressAlwaysAllowRule`. When the prompt should start with the decline option, the hint is `defaultToNo`. Both are optional, and both were introduced in version 0.3.268.